A QA tester needs to send a fake "meeting started" event to her team's Zoom webhook server, but the server answers unsigned requests with 401. She has to sign the request herself.

The webhook server example in the partner-built Zoom plugin generates the signature in the shell. The message has the form `v0:${TIMESTAMP}:{JSON body}`, and the signature is `v0=` followed by the message's HMAC-SHA256 hash in hex:

```bash
TIMESTAMP=$(date +%s)
MESSAGE="v0:${TIMESTAMP}:{\"event\":\"meeting.started\",\"payload\":{\"object\":{\"id\":\"123\",\"topic\":\"Test\"}}}"
SIGNATURE="v0=$(echo -n "$MESSAGE" | openssl dgst -sha256 -hmac "YOUR_SECRET" -binary | xxd -p)"
```

She then POSTs the event with curl to `/webhook`, adding `-H "Content-Type: application/json"`, `-H "x-zm-signature: $SIGNATURE"` and `-H "x-zm-request-timestamp: $TIMESTAMP"`. The server recomputes the hash from the timestamp header and the request body, so the posted JSON must match the signed JSON. The example as written signs the topic `Test` but posts `Test Meeting`, and she should make the two identical.